**Q: Our poller waits out 404s on cloud sessions until they start. Should I reuse that logic for `Local session not found.` in the Compliance API?**

Don't reuse it. The waiting makes sense for remote sessions, which run in the cloud: one whose `status` is `pending` has no transcript yet, and its messages endpoint returns 404 until the session starts. Local sessions, which run on users' machines, have no provisioning (`pending`) state, so `Local session not found.` has no transient form.

Confirm the ID against `GET /v1/compliance/apps/sessions/local` instead of polling. Be careful to separate this message from `Local sessions are not available.`, a different 404 on the same endpoints that can be temporary.